**One handler for every idle event in Claude Managed Agents: good enough?**

*Right now I send the next prompt whenever `session.status_idle` shows up.*

That covers only one of three cases. In Claude Managed Agents (beta), `session.status_idle` means the agent has stopped and is waiting for input, and `stop_reason.type` on the event gives the reason:

- `end_turn`: the agent finished its turn, or you interrupted it. Send a `user.message` when you have more work.
- `requires_action`: one or more tool calls need an answer from you, such as a custom tool call or a confirmation request. Answer each blocking call.
- `budget_reached`: the session's tracked list cost reached its budget. Change or remove the budget.

Branch on that value, and send your next prompt only in the `end_turn` branch.